Not every platform supports Claude Managed Agents (beta), and where it is unsupported the alternative is the Messages API with tool use. Where it is supported, a developer has to create persistent agents, start sessions, stream events and handle tool confirmations in the project's language. The client also deals with credentials, interrupts, file-mount pitfalls, lossless stream reconnect and the `processed_at` queued/processed gate. Claude finds guidance on each of these points, along with which platforms offer support, in the `claude-api` Agent Skill.